Marcus maintains his team's agent skills and is tidying a copy of the partner-built Zoom plugin from anthropics/knowledge-work-plugins. In the `skills/ui-toolkit` folder he finds a `RUNBOOK.md` and wonders whether a skill must include such a file, or which file actually counts as the starting point.

The UI Toolkit 5-Minute Preflight Runbook answers this in its own note on the skill doc standard. `SKILL.md` is the agent-skill standard entrypoint, and it also serves as a navigation convention when skill docs grow larger. The runbook describes itself differently: it is an operational convention that is recommended, and it is not a required skill file. So Marcus should treat `SKILL.md` as the entry file, and keep `RUNBOOK.md` as a recommended companion for troubleshooting the Zoom UI Toolkit.